**A browser-side way to manage data sharing with Anthropic**

Two of Anthropic's three methods for controlling how and when personal data is shared or used are clicked on its own sites: a Privacy choices link in the footer of anthropic.com and a Your privacy choices item in the claude.ai overflow menu. Cookies in the Necessary category cannot be refused. The remaining method is set in the browser itself, by enabling global privacy controls.